**Observe mode in pr-review-crew**

Observe mode is where the README of the pr-review-crew quickstart (anthropics/claude-quickstarts) says to start when running its crew of Claude review agents in CI. The README advises reading every comment the crew leaves before you turn on its fixes. The comment from the quickstart's demo describes the mode this way: "Observe mode: this is what the crew would ask for, and it asked no one." For what your repository must set, the README refers to `ci/README.md`.